To fit a charcoal sidebar, the developer of an esports statistics site duplicated the whole style rule for the "Link your Claude account" button and began inverting its colors by hand.

That copy is unnecessary, and hand-picked colors aren't allowed. The CSS of the Claude button for Claude Platform OAuth already includes a dark version. Add `claude-button-dark` beside `claude-button` on the element, keeping both classes: `class="claude-button claude-button-dark"`. The second class overrides four CSS variables:

```css
.claude-button-dark {
  --claude-button-fill: #141413;
  --claude-button-fill-hover: #262624;
  --claude-button-text: #FAF9F5;
  --claude-button-border: #73726C;
}
```

Layout, font and sizes still come from `.claude-button`, which reads those variables for its background and border. Choosing light or dark is one of the two permitted changes to the look, and size is the other. Claude Platform OAuth is a Beta Service, so it can change and might not be suitable for production use.